**Five misconceptions about hill-climb reports**

The `/claude-api hillclimb` workflow in the claude-api skill improves a Claude app round by round against a fixed eval and builds a `report.html` for each flow (one optimization effort, stored in `.claude/hillclimb/<flow>/`). It has a full viewer, `build-report.mjs`, and a lite builder, `build-report-lite.mjs`.

*"The report needs its own export step."* It does not. Either builder works from the round's existing `summary.json`, `results.jsonl`, `traces/` and `change.*` files, and either one also emits `trajectory/scores.tsv`.

*"A round that cost `$0.00` found a huge saving."* A zero cost, like a `0.0s` latency, points to a bug in the eval runner. The same verdict applies when result rows are missing the `usage` or `latency_s` fields that those columns rest on.

*"Trace-format problems only surface after rendering."* With the full viewer, `build-report.mjs <flow> --check` flags the common mistakes and renders nothing. The flag belongs to the full viewer only.

*"Either builder can tie parallel flows together."* Only the full viewer can. Running `build-report.mjs --index .claude/hillclimb/` writes an `index.html` with a link to every child flow's report.

*"A better dashboard can take the place of `report.html`."* A requested chart, on-page diff or dashboard that the report lacks is built as an extra page beside `report.html`, and the standard report stays. The part of `shared/evals/report/SCHEMA.md` titled "Pages beyond `report.html`" covers how to build such a page.